A graduate student named Adaeze stepped in during a Claude task to log in to her library portal. While there, she thought of opening a personal page to look something up, guessing that Claude was shut out until she finished.

Her guess is half right. In Claude's cloud browser, a browser that runs on Anthropic's servers (in beta, rolling out gradually on Pro, Max, and Ultra plans), selecting "Take control" stops Claude from using the browser while she is in control. It does not stop Claude from seeing: Claude can see what she enters, and it can see any pages that are still open when she hands the browser back. If Adaeze doesn't want Claude to see a page, it should not be open at hand-back, which also happens by itself after a time limit or when she closes the browser's panel.